Who can automate changes to Claude Tag Bundles, such as editing instructions or attaching a Bundle to a Slack workspace? Only a Claude Enterprise organization can, because other organizations don't have access to this API. The feature is in beta. It's named the Claude Tag API, and its beta header has the value `experimental-claude-tag-2026-10-21`.